**`hooks/hooks.json` in claude-for-legal plugins**

`hooks/hooks.json` is the hook configuration file of a plugin in Anthropic's `claude-for-legal` repository, and most plugins ship it as an empty stub. Two plugins do not have the file at all. The repository's `CLAUDE.md` says that hooks are optional and that "the missing files are not a bug", and it includes the absence in its list of things to leave alone.